**My manager pasted the SWE-bench Pro number from the Claude Opus 5.5 system card next to the one in Anthropic's cost-per-task measurements, and they don't match. Is one of them a typo?**

The two numbers measure different things. The system card's SWE-bench Pro results for Claude Opus 5.5 come from runs at `max` effort on a different problem set. Anthropic's cost and score measurements use a 482-problem subset of the benchmark, selected because those problems are compatible with Anthropic's evaluation harness. Scores from that subset are not comparable to the system card's, and they are not comparable to the public SWE-bench Pro leaderboard either. Use the subset figures to compare Claude models and effort settings against each other, then confirm those comparisons on your own tasks.